**Forum thread: "Is plain RAG enough for my case-law tool?"**

**Question.** I am building a research assistant on the Claude API over a few thousand court opinions. Many of them are very long, and my users must get the exact opinion that answers their query. I planned ordinary retrieval-augmented generation (RAG). Will that hold up, and where can I find sample code?

**Accepted answer.** RAG is the usual starting point for searching documents with an LLM, so the plan is reasonable. Two situations are known to strain a basic setup, though: large documents, and work in which precise information retrieval is crucial. You describe both. Basic RAG might be insufficient here, which is a risk and not a certainty.

The alternative to look at is an advanced RAG approach called summary indexed documents. You have Claude produce a concise summary of every opinion in your corpus. For each query, you then have Claude rank those summaries by relevance.

Two Claude Cookbook recipes will help:

- **Summarization recipe** (https://platform.claude.com/cookbook/capabilities-summarization-guide). Go to its summary indexed documents section for more detail and a code-based example. The recipe also contains a fully implemented example of using Claude to summarize contracts.
- **Citations recipe** (https://platform.claude.com/cookbook/misc-using-citations). It gives guidance on ensuring that information is accurate and explainable.

**Follow-up from the asker.** Which recipe has the retrieval code?

**Reply.** The summarization recipe has it. Read the Citations recipe for the separate matter of accuracy and explainability in what your tool reports.